Designing the schema for a verdict store means deciding now what later lookups will need. For a production AI security server in Inference hooks, a feature restricted to Claude Enterprise organizations, one such lookup starts from a denial in the Activity Feed and ends at the server's own record. The denial activity carries a value that the server itself returned, and the join relies on your records holding that value too. Give the schema a place for it beside each verdict, and fill it with the `reference_id`.